`OfString` is the variant of `anthropic.BetaSessionNewParamsAgentUnion` that identifies an agent by its ID string when starting a Claude Managed Agents session with the Anthropic Go SDK. The union is the type of the `Agent` field in `BetaSessionNewParams`, and the ID is wrapped with `anthropic.String`. The agent must already exist, and its ID is the one returned by `client.Beta.Agents.New`.

```go
Agent: anthropic.BetaSessionNewParamsAgentUnion{
    OfString: anthropic.String(agent.ID),
},
```